A retail chain's platform engineer pushes all Claude Desktop settings through MDM and never uses the Enterprise Admin Console. He would prefer not to roll out separate Mac and Windows scripts just to deliver a Box secret.

His setup offers a shorter route. When configuration for Claude Desktop on third-party inference is managed through MDM or a bootstrap server instead of the console, the Box server entry can carry the client secret inline:

```json
{
  "name": "Box",
  "transport": "http",
  "url": "https://mcp.box.com",
  "oauth": {
    "clientId": "YOUR_BOX_CLIENT_ID",
    "clientSecret": "YOUR_BOX_CLIENT_SECRET",
    "authorizationServer": ["https://api.box.com"]
  }
}
```

He replaces the two placeholders with the client ID and secret generated in the Box Admin Console. Entries made in the Enterprise Admin Console get the Box secret from a helper script on each device.